**Q: More evals are always better, so we should aim for hundreds per topic for our analytics agent, right?**

Anthropic's experience suggests otherwise. Its data team reported on June 3, 2026 that it found diminishing returns past a few dozen offline evals per topic, with "growth" as an example of a topic, and that this ceiling drops with each new model generation. The team doesn't prescribe one fixed count. It says the appropriate number depends on the complexity of the business area and of the underlying data model, and that you should calibrate it by tracking how well offline accuracy predicts online accuracy.